Sampling parameters, namely `temperature`, `top_p`, and `top_k`, don't belong in requests to Claude Haiku 5.5. When migrating Messages API code from an earlier Haiku model such as Claude Haiku 4.5, remove all three from the request. Their role passes to prompting: describe the behavior you want in the prompt, and let those instructions guide what Claude Haiku 5.5 produces.